**Q: I want to reject oversized requests in my app before paying for them. Does the size check cover the system prompt, or only the chat messages?**

It covers what you pass in, and the system prompt can be part of that. In the Anthropic Python SDK, `client.messages.count_tokens(...)` takes the `model`, `messages` and `system` of the request you plan to send, and returns an object whose `input_tokens` field gives the input size:

```python
count_response = client.messages.count_tokens(
    model="claude-opus-5-6",
    messages=messages,
    system=system
)

if count_response.input_tokens > my_limit:
    print("Too large, skipping the call")
```

`my_limit` is a threshold that you choose. Because the count arrives before the real `messages.create` call, you can check the input cost first and decide whether to proceed.